Brewers using a batch-planning assistant paste long fermentation logs into the chat box, and the agent also needs the repository that holds the brewery's calculation scripts. Claude Managed Agents (beta) covers both needs with session resources, which are items attached to a session. AddResource accepts a `file` resource, suited to the log, or a `github_repository` resource, suited to the scripts:

```http
POST /v1/sessions/{session_id}/resources
x-api-key: <key>
anthropic-version: 2026-10-21
anthropic-beta: managed-agents-2026-04-01
```

Python and TypeScript code reaches this endpoint through `client.beta.sessions.resources.add`. The developer should check the environment type before building on it. A self-hosted environment rejects both `file` and `github_repository`; the only resource it accepts is a `memory_store`, and only at session creation.